Before filing a request with the cloud administrator, the developer of a hiking-trail description generator wants a complete list of what must change in AWS so that her Lambda function can reach Claude with its AWS identity.

For Workload Identity Federation through AWS STS, where the function exchanges an AWS-signed OIDC token for Claude API access, the AWS side takes three steps:

1. **Enable outbound web identity federation** for the AWS account. The flag is off by default and is found under **IAM > Account settings**.
2. **Grant `sts:GetWebIdentityToken`** to the IAM role that the function runs as, so it can call the `GetWebIdentityToken` API.
3. **Find the account's STS issuer URL**, of the form `https://<uuid>.tokens.sts.global.api.aws`. It appears in the **Get Token Issuer URL** field once step 1 is done.

She then registers that URL with Anthropic as the federation issuer.